A data manager at a university lab maintains an exported spreadsheet of studies that goes stale within weeks. Before letting his team ask Claude instead, he wants to know where the answers would come from and how fresh they are.

Claude's ClinicalTrials.gov connector queries ClinicalTrials.gov's RESTful API v2. That API accesses a PostgreSQL database that is updated daily with trial registration data submitted by study sponsors. The database has structured fields for conditions (using MeSH terminology), interventions, locations, eligibility criteria, outcome measures and study design parameters.

His team's questions therefore draw on sponsor-submitted records refreshed each day, rather than on an old export. Each individual user goes to Settings > Connectors in Claude, finds "ClinicalTrials.gov" and clicks "Connect", then asks about trials by condition, intervention or location.